Olu sets calendar reminders by hand whenever he adds a certificate authority's certificate to one of his team's tunnels, copying the end date from an email. He would prefer his script to create the reminder from whatever the API sends back.

The Create Tunnel Certificate endpoint of the Claude API (`POST /v1/tunnels/{tunnel_id}/certificates`) returns a `BetaTunnelCertificate` object, the record of a CA certificate attached to a tunnel, and two of its fields carry the dates he wants. The `created_at` field is an RFC 3339 datetime string for the moment the certificate was registered. The `expires_at` field is an RFC 3339 datetime string for when it expires, or `null` if it does not expire. Olu's script should check for `null` before parsing and skip the reminder in that case.

This endpoint is in the Tunnels API research preview, which requires `anthropic-beta: mcp-tunnels-2026-06-22` and may change without a deprecation period.